"Multi-player mode" is how Sachin Malhotra described troubleshooting incidents with Claude Tag, the product behind Anthropic's on-call agent for CI/CD failures. Either the human or Claude can steer the investigation or add a hypothesis in real time, working together. In his August 18, 2026 article, Malhotra tied this to a limitation: even with its tools and context, the on-call Claude doesn't always get it right the first time, and human intuition and experience matter.